# Which name to use: a decision guide for the TRES Finance `report` query

The tres-report-create skill, which ships in the TRES Finance plugin for Claude Code, reads finished exports through a GraphQL query called `report`. Several plausible names are wrong, and according to the skill the mistakes fail silently.

**To sort results,** choose the argument `ordering`. The name `orderBy` is incorrect.

**To read the report's type,** select `exportFormat`. On this query the field is not called `exportType`.

**To locate a particular report,** filter on `name`. Filtering on `exportFormat` looks reasonable but does not work. A trigger sends a format in UPPER_CASE, such as `ROLLUP_BREAKDOWN`, whereas TRES stores it in lowercase as `rollup_breakdown`. An exact filter on the uppercase value matches no rows.

**To get the file,** select `link`, which is a presigned S3 URL. The skill names `downloadUrl` as the wrong choice.

**To show that file to the user,** wrap the URL in a markdown link. The skill tells Claude never to paste the raw presigned address into chat, because it is long, ugly and full of credentials. The full URL goes in the link target, and the visible text stays short and human. A generic label works:

```markdown
[Click here to download your report](<link>)
```

The label may also be fitted to the report:

```markdown
[Download your ERP Pre-Sync report (CSV)](<link>)
```

Either way, the user should be told that the link is presigned and expires after a limited window of roughly 24 hours.